Getting finance-specific plugins into Cowork, in the Claude Desktop app, starts with adding a GitHub repository as a plugin marketplace. The set is layered: add-on plugins for investment banking, equity research, and private equity all build on a single core plugin called financial analysis. Both the core and the add-ons are published together in one public repository, and the address to add is `https://github.com/anthropics/financial-services`.